All 19,000 employees of one firm were given Claude, for use in client work as well as internal operations, as one part of that firm's suite of AI platforms and tools. The firm is Bain & Company. When Bain advises clients on enterprise rollouts, its own deployment is a reference point, and the partnership it announced with Anthropic on August 25, 2026 builds on that firm-wide deployment.